**A colleague is going to finish the browser login for me. Can my MCP Inspector script just sit there until they're done, without hanging forever?**

That is the job of `--wait-for-auth <sec>` in the MCP Inspector CLI, meant for use after you hand a login off to a human. The CLI polls the OAuth state file until a token for the URL in `--server-url` appears, then injects that token.

```bash
mcp-inspector --cli --transport http --server-url https://api.example/mcp \
  --wait-for-auth 120 --method tools/list
```

The number is the timeout in seconds, so this example waits up to 120 seconds. If no token arrives in that time, the command exits with code `3` and the error `auth_wait_timeout`, which your script can check for.